An above-level extension in a tiered social studies lesson has to be labeled with the kind of new thinking it demands, chosen from the quality types in rule R7 (such as a new cognitive operation or an open generative task). That label shares a row with the Below scaffolds and the At supports, each cell written as fragments within a 25-word limit. A separate row gives each tier a single specific conferring prompt. These are the Scaffolds / extension and Conferring move rows of the Tier Design table in the teacher plan of Anthropic's `k12-lesson-differentiation` skill.